**So I archived one of our federation rules yesterday, and today I went looking for which workspaces it used to cover. The workspace fields are blank. Did something break, or is that supposed to happen?**

That is the expected result. In the Claude API, archiving a federation rule through `POST /v1/organizations/federation_rules/{federation_rule_id}/archive` clears the rule's workspace targeting, meaning the settings that tie the rule to particular workspaces. Two fields are emptied: `workspace_id`, the legacy binding, and `workspace_ids`, the list of workspaces. If you want a record of which workspaces a rule was enabled for, note those values before you archive it.